When staff join or leave, a desktop support engineer registers Zoom hardware, hands it to a new owner or removes it. He wants to automate those steps and needs a permission that allows changes.

`device:write:admin` is the Zoom classic OAuth scope (named app permission) described as "View and manage device". The classic-scopes reference in the partner-built Zoom plugin for Claude, in anthropics/knowledge-work-plugins, associates ten APIs with it:

- List devices
- Get device detail
- Add new device
- Change device
- Delete device
- Assign a device to a user or commonarea
- Assign a device to a group
- Change device association
- Upgrade ZPA firmware or app
- Delete ZPA device by vendor and mac address

His onboarding script can add a device and assign it to a user, common area or group, and his offboarding script can change the association or delete the device.